To get an overview of a contract open in Microsoft Word, you can ask Claude to summarize the key commercial terms, namely the parties, the term, the governing law, and anything off-market. A second request can surface the provisions that depart from standard market position, ordered by severity. Both are legal contract review uses of Claude for Word, Anthropic's add-in for Pro, Max, Team, and Enterprise plans. Use it only with trusted documents, since counterparty files can contain hidden instructions that manipulate the add-in.